**Our channel is busy and by Friday nobody remembers what we decided. Is there a way to get one recap for the week?**

A weekly channel digest in Claude Tag handles this. Claude posts one recap at the end of each week, which gives the channel a single place to see what happened. You set up this routine (a scheduled job) by sending one message in the channel:

```text
@Claude every Friday at 3pm Eastern, post a digest of this week in this channel: what got decided, what's still open, and anything waiting on someone.
```

The message names three things for the digest to cover: decisions, open items, and anything waiting on a person. Adjust the day and time as you like, but state the timezone, since Claude Tag schedules run in UTC.